**How long is the credit token from a Claude refusal good for? We show the user a "try another model" button, and people don't always click right away.**

You have 5 minutes, counted from the refusal. Fallback credit (beta) lets you retry a refused request on another model without paying to cache the conversation twice, and the token in `stop_details.fallback_credit_token` is what claims it. If the user clicks after the 5 minutes, the retry gets a 400 error or reports the reason `expired`, and nothing you change will redeem that token.

Inside the window, the number of redemptions is unlimited, so a double click or a resend is fine. Tokens from message threads are the exception: each has 1 use.